**Creating a worker identity and reading back its ID**

A museum audio-guide company is scripting its setup end to end. One step has to make a non-human identity for the process that calls Claude, and the next step needs that identity's ID.

With Workload Identity Federation (WIF), this identity is a service account, the thing a federated token acts as. The Python SDK creates it through the Admin API, using an `org:admin` OAuth token (Admin API keys are refused):

```python
client = anthropic.Anthropic()

service_account = client.organization.service_accounts.create(
    name="inference-worker", organization_role="developer"
)

print(f"id: {service_account.id}")
```

What comes back is the new account itself. Among its fields are `id` (beginning `svac_`), `name`, `organization_role`, `created_at`, and `type`, whose value is `"service_account"`. The script can take `service_account.id` from the response and hand it to the following step without a separate lookup.